**Prompts in the image, working directory in the clone**

Prompts sitting at `/app/prompts/` inside the Docker image, while the agent subprocess works in a cloned repo without them, is the mismatch that appears under the intended way of deploying the long-horizon coding agent demo. That pattern points the agent at a separate target repo, usually a thin one holding nothing but `.github/` workflows. The mismatch does not arise when the original harness repo is cloned, since `prompts/` is committed there. LEARNINGS.md in the archived anthropics/riv2025-long-horizon-coding-agent-demo repository describes this difference between the two setups.